A museum's exhibit-planning app needs printable PDF guides from Claude. Its developer tried listing Anthropic's ready-made PDF package next to the tools and is unsure which request field it belongs in.

The package is an Agent Skill, a folder of instructions, scripts, and resources. In the Messages API, Skills go in the `container` parameter, inside a list named `skills`. Each entry has three possible fields. `type` is required and is `anthropic` or `custom`. `skill_id` is required and identifies the Skill. `version` is optional and pins the Skill to a specific version.

In the Python SDK, the two relevant arguments to `client.messages.create` look like this:

```python
container={
    "skills": [{"type": "anthropic", "skill_id": "pdf", "version": "latest"}]
},
tools=[{"type": "code_execution_20250825", "name": "code_execution"}],
```

The `tools` array holds the code execution tool, which Skills require, while the Skill itself stays in `container`.